**Output tokens you're billed for but can't read**

Usage figures from the Messages API can exceed what the visible text suggests. An example response from `claude-opus-5-6` answered with one letter and reported the numbers below. The `output_tokens` count covers thinking too, since thinking is billed as output whether or not any of it is shown. Nothing was shown here because no summary of the thinking was requested, which leaves the `thinking` field of the `thinking` block empty. The control for spending fewer tokens is the effort level, which can be set lower.

```json
{"usage": {"input_tokens": 95, "output_tokens": 31}}
```